**Claude in Azure Foundry: retention per Azure Subscription**

Claude in Azure Foundry configures data retention for each Azure Subscription. Covered models, meaning Mythos-class models and similarly capable future models that Anthropic designates, require prompts and outputs to be retained for 30 days. An organization that has Zero Data Retention configured therefore needs to create and use a separate Azure Subscription to access these models.